**Multi-turn conversation on the Claude Messages API, `display` set to `"titles"`. Any special handling for those thinking blocks on the next request?**

None. With the thinking titles beta (`thinking-display-titles-2026-12-01`), a thinking block holds short status lines where a summary would otherwise be, but it is still an ordinary `thinking` block. The usual rules for sending thinking blocks back apply to it, and you return it unchanged.

In practice, keep your display code separate from your conversation history. If the interface trims the trailing newline from a title or shows only the latest one, do that on a copy, and send back the block as the API delivered it.